**When a Zoom integration breaks, what does the Zoom plugin's debugging skill have Claude check first, and what comes after?**

Auth and app configuration come first. The debug-zoom-integration skill, in the partner-built Zoom plugin of anthropics/knowledge-work-plugins, gives Claude a triage order, meaning a sequence for examining the layers of a failing Zoom integration. It has five steps:

1. Auth and app configuration
2. Request construction or event verification
3. SDK initialization or platform mismatch
4. Media/session behavior
5. MCP transport and capability assumptions

Under this order, a failing SDK join is examined for auth and request problems before SDK initialization, which is step three. MCP transport and capability assumptions are the final step.